# Why a browser agent needs layered safeguards

The browser toolset, in beta in Anthropic's Python and TypeScript SDKs, connects Claude's browser use tool to a driver, the code that operates the browser. A supported model such as `claude-opus-5-6` chooses its next action from the pages it reads, so page content is an attack surface. A hostile page, or text that someone injected into a page, can try to reach internal services, copy files off the host, or set off actions with real effects.

Nothing screens URLs by default. The Claude API doesn't filter the URLs that Claude opens, and the SDK checks none until you give it a URL policy.

A throwaway browser is the only case exempt from hardening. Any other deployment takes six steps first:

1. Write a URL policy, a function that refuses every `navigate` URL the task doesn't need.
2. Intercept requests in the driver and test each one against the same rules.
3. Give the container an egress policy, so the network blocks what the driver can't see.
4. Confine uploads and downloads, or leave uploads off.
5. Gate consequential members of the toolset with `confirm`, an approval callable.
6. Isolate the browser host in a dedicated container or VM for each session.

Responsibility for these steps is split. The SDK applies steps 1, 4, and 5, using the policies and the callable that you pass to it. Steps 2, 3, and 6 belong to your driver and your deployment. A team that has passed every policy and the `confirm` callable has therefore finished three of the six steps, and interception, egress rules, and per-session isolation remain to be built.